**Coverage of the Zoom plugin's Chatbot API inventory**

The Chatbot API inventory (`chatbot.md`) in the partner-built Zoom plugin for Claude, part of Anthropic's `knowledge-work-plugins` repository, lists 4 endpoint operations, 3 path templates and 1 tag. A tag is a label that groups operations, and the single tag here is "Chatbot Messages". The operations send, delete and edit a chatbot message, and handle link unfurls:

```
POST   /im/chat/messages
DELETE /im/chat/messages/{message_id}
PUT    /im/chat/messages/{message_id}
POST   /im/chat/users/{userId}/unfurls/{triggerId}
```